F1, F2 and F3 are the three F-series tasks in the eval suite of the StockPilot workshop (Code with Claude 2026), which grades an inventory-management agent. F1 is the daily low-stock sweep and asks, "Does the top-seller stockout get caught — in time?" F2 is the promo reorder with forecast and asks, "Can the buyer trust the recommendation?" F3 is batch low-stock alerts and asks, "What do 10 routine alerts cost us?"